Priya maintains a Claude Code plugin for her documentation team and wants one file that holds both a few switches and a longer block of written instructions that her bash scripts can read. The plugin-settings skill in the plugin-dev toolkit, part of Anthropic's claude-plugins-official GitHub repository, covers this with `.claude/plugin-name.local.md` files and includes a reference on parsing them in bash.

Such a file is markdown with YAML frontmatter, a block of fields between two `---` lines. The fields can be strings, numbers, booleans or lists:

```markdown
---
field1: value1
field2: "value with spaces"
numeric_field: 42
boolean_field: true
list_field: ["item1", "item2", "item3"]
---

# Markdown Content
```

Priya's switches go in the frontmatter. Her instructions go in the markdown body below the second marker, which a script can extract separately and which is useful for prompts, documentation or additional context.